A team that already operates a server can send its app's Claude traffic through it. The beta Swift package Claude for Foundation Models has three credential modes on `ClaudeLanguageModel`. `.apiKey` is meant only for iterating in development, and `.appAttest` suits apps that ship without a back end. The remaining mode fits the team with a server: `auth: .proxied`, paired with the relay's `baseURL`. Pass `[:]` as the headers if the proxy needs none to authorize the caller.

```swift
ClaudeLanguageModel(
  name: .opus5_5,
  auth: .proxied(headers: [:]),
  baseURL: URL(string: "https://api.example.com/claude")!
)
```